**The Zoom app type that accepts both `me` and `userId`**

Of the three app types compared in the Zoom Plugin's API Architecture reference, one lets a Zoom REST API request identify a user either by `userId` or by the keyword `me`. In that case `me` refers to whoever installed the app. This is the account-level OAuth app; user-level OAuth apps must use `me`, and Server-to-Server OAuth apps must not.